**Q: Why does Claude stop for permission before saving holdings to my analytics platform in a rebalance review?**

Because the save is permanent as far as the plugin is concerned. Anthropic's Claude for Financial Advisors plugin has no tool that deletes a saved portfolio, so its portfolio-rebalance-review skill saves one only with the advisor's agreement. The request is kept short and covers what would be saved, where, under what name, why, the fact that it stays, and both answers including the no. The skill's wording ends: "I can't delete it afterwards — OK to save it, or should I leave the analytics out?" Announcing that a save is about to happen does not count as asking.